# Reporting data problems instead of hiding them

Several rules in the downtime record contract (version 3) of Anthropic's claude-for-manufacturing plugin make a weakness in the data visible to whoever reads the daily report. The contract governs the handoff from `breakdown-diagnosis`, the skill that emits a record of a machine stoppage, to `daily-production-report`, the skill that consumes it.

Reason codes are the clearest case. The `reason_code` field holds the code that the plant itself recorded, verbatim, such as `MECH-04` in the contract's sample record. The emitting skill is told not to remap it to a canonical vocabulary on the way across. The reasoning is that inconsistent codes, or codes that fall heavily under "Other", amount to a coverage problem, and `daily-production-report` has the job of reporting that problem as a finding. A producer that normalized the codes on emit would destroy the signal the consumer needs. A record with no `reason_code` gets the same treatment: the report degrades and states the coverage problem.

Ongoing stoppages follow a similar pattern. If `ended_at` and `duration_minutes` are both null, the machine is still down and has no duration to rank. The report puts the stoppage under exceptions as ongoing and excludes it from the minutes ranking, and it must also say that the exclusion happened.

A third case concerns where maintenance data came from. A plant may have no live connector to its CMMS (computerized maintenance management system), so the record draws on exported maintenance history. The single change the contract then requires is disclosure. The freshness banner of `daily-production-report` names the record as export-sourced, "so nobody reads a nightly export as this morning's tickets."